Three to five student errors is the target when selecting misconceptions for a formative math check, ranked by relevance to the confirmed learning component instead of the whole standard. Should the Learning Commons Knowledge Graph supply fewer than three relevant ones, Claude may add errors from its own knowledge, though inventing a documented error is forbidden. Every error gets a label, either prerequisite gap or on-grade confusion. These selection rules belong to the k12-check-for-understanding skill in anthropics/k12-teacher-skills.